Claude Opus 5.6 and Claude Sonnet 5.6 lead the current Claude lineup on recency. Their reliable knowledge cutoff, the date through which a model's knowledge is most extensive and reliable, is October 2026. Claude Fable 5.2 and Claude Haiku 5.5 have a cutoff of June 2026. The training data cutoff, a separate date covering the broader range of data used, lands in the same month as the reliable knowledge cutoff for each of the four: October 2026 for Opus 5.6 and Sonnet 5.6, June 2026 for Fable 5.2 and Haiku 5.5.